A solo developer building a meal-prep subscription site plans the weekend: create a Google Cloud project on Saturday morning, install an SDK, and have Claude writing menu descriptions by lunch. The plan assumes that a project and a Google login are the only prerequisites.

Claude Models on Google Cloud (Anthropic managed), the Claude API that Anthropic operates and exposes through a Google Cloud project, has a first-time setup with three parts. The developer needs a Google Cloud Marketplace subscription, which is also where billing happens. Two services have to be enabled. An Anthropic organization is required as well, even though the app will authenticate with Google credentials.

With those in place, the developer installs the latest release of the SDK for the site's language and constructs its Google Cloud client, such as `AnthropicGoogleCloud()` in Python. These clients are in beta.